# Comparing Status and Reporting in pinterest-ads, reddit-ads and snapchat-ads

Social Ads by OG, a Claude marketplace plugin for paid social advertising, lists rejected ads and cross-platform paid social reports among the things it covers, together with campaigns, budgets and pixels. Three of its platform components, those for Pinterest, Reddit and Snapchat, mention ad status explicitly in the listing, and each does so in its own terms.

| | `pinterest-ads` | `reddit-ads` | `snapchat-ads` |
|---|---|---|---|
| Objects | Ad accounts, campaigns, ad groups, ads, shopping ads | Ad accounts, campaigns, ad groups, ads | Ad accounts, campaigns, ad squads, ads |
| Status shown | Review status | Status and rejection reasons | Delivery and review status |
| Reports | Performance and targeting reports | Performance reports and change history | Performance reports with breakdowns and attribution windows |
| Also named | Search trends, keyword volumes | Pausing, budgets and edits, posts | Creatives and media, audiences |

All three descriptions begin with ad accounts and campaigns and then reach ads. Between campaigns and ads, Pinterest and Reddit have ad groups, whereas Snapchat has ad squads. Pinterest adds shopping ads as a separate kind of ad.

The status wording differs as well. Reddit's entry speaks of rejection reasons, Snapchat's pairs delivery status with review status, and Pinterest's refers to review status for its objects.

On the reporting side, each entry has performance reports plus something of its own: targeting reports for Pinterest, change history for Reddit, and breakdowns and attribution windows for Snapchat. Search trends and keyword volumes appear under Pinterest.